**A colleague says only headers that start with `fallback-credit` unlock the retry discount. Our Claude API calls carry `server-side-fallback-2026-07-01`. Is she right?**

Not on the Claude API. There, `server-side-fallback-2026-07-01` meets the beta header requirement for fallback credit, and so does `server-side-fallback-2026-06-01`. Fallback credit is the beta Messages API feature in which a refusal returns a token that lowers the cost of retrying on another model.

Both `server-side-fallback` headers also count on Claude Platform on AWS, Claude Models on Google Cloud (Anthropic managed) and Microsoft Foundry. Her rule does describe the remaining platforms: Amazon Bedrock, Amazon Bedrock (bedrock-runtime) and Claude Models on Google Cloud (Google managed) list only the `fallback-credit` headers. One related limit applies: a retry that redeems the token can't set `fallbacks`.